A developer at a sports analytics shop uses one terminal for everything, with client credentials exported in it. He is about to restart self-hosted Claude Managed Agents on Docker Compose to replace the sample server API key. His stack has an extra egress file and a custom project name.

That shell needs preparing. Compose forwards three variables to the server, which would use them for model calls, so he clears them. He also names all his Compose files:

```bash
unset ANTHROPIC_BASE_URL ANTHROPIC_API_KEY ANTHROPIC_AUTH_TOKEN
export COMPOSE_FILE=docker-compose.yml:docker-compose.egress.yml
```

When a stack uses extra files, `COMPOSE_FILE` must contain each one, `docker-compose.yml` included, plus `docker-compose.override.yml` if it exists. Because his project name is custom, he exports it as `COMPOSE_PROJECT_NAME` too.